**Restricting which GitHub accounts can be linked**

A Team or Enterprise Owner who wants only certain GitHub organizations and personal accounts linked to their organization can set that limit in Claude Code on the web. The control starts out turned off, so the Owner has to enable it. It was released on December 1, 2026, in Claude Code 2.1.334, under the name Git providers.